**The `BedrockInvoke` policy**

`BedrockInvoke` is the policy that the Claude Office add-in's Bedrock setup attaches to the `ClaudeBedrockAccess` IAM role. It allows two actions, `bedrock:InvokeModel` and `bedrock:InvokeModelWithResponseStream`, on Anthropic foundation models and on the account's `us.anthropic.*` inference profiles. `ACCOUNT` in the command is the AWS account ID.

```bash
aws iam put-role-policy --role-name ClaudeBedrockAccess \
  --policy-name BedrockInvoke \
  --policy-document '{
    "Version": "2012-10-17",
    "Statement": [{
      "Effect": "Allow",
      "Action": ["bedrock:InvokeModel", "bedrock:InvokeModelWithResponseStream"],
      "Resource": [
        "arn:aws:bedrock:*::foundation-model/anthropic.*",
        "arn:aws:bedrock:*:'"${ACCOUNT}"':inference-profile/us.anthropic.*"
      ]
    }]
  }'
```